Suppose the Claude Tag Bundle `capp_011CZkZjLP1cWxj5EtMmdgbq` holds a single Plugin, `plugin_01JyHfbRkZvD1gW7oTqXc3Ne`. Asking the Claude API for that Bundle's Plugins produces this body:

```json
{"bundle_id": "capp_011CZkZjLP1cWxj5EtMmdgbq", "plugin_ids": ["plugin_01JyHfbRkZvD1gW7oTqXc3Ne"], "type": "bundle_plugins"}
```

The Bundle's identifier comes back alongside an array with the one Plugin identifier and the fixed `type` value. This is the shape of a successful 200 response from the beta route `GET /v1/organizations/claude_tag/bundles/{bundle_id}/plugins`, called Get Bundle Plugins.